Given a user profile ID like `uprof_011CZkZCu8hGbp5mYRQgUmz9`, one Claude API call gets you a URL that lets that end customer link the profile to their Anthropic organization in the Verification Portal. With Anthropic's Python SDK, pass the ID and an action:

```python
client = anthropic.Anthropic()

action_url = client.user_profiles.action_urls.create(
    "uprof_011CZkZCu8hGbp5mYRQgUmz9",
    action={"type": "enroll_end_user"},
)

print(action_url.url)
```

Over HTTP this is `POST /v1/user_profiles/{id}/action_urls` with `action.type` set to `enroll_end_user`. Claude Platform on AWS has a separate `enrollment_url` call for this job, and Microsoft Foundry doesn't offer `action_urls`.